**I assumed a slow reply from my Inference hooks server always counts as a deny. True?**

Not necessarily; it depends on your organization's failure handling setting. Inference hooks (Claude Enterprise) wait for your AI security server's allow or deny verdict until the verdict timeout, which is 5 seconds by default and which your organization configures.

Three situations fall to failure handling: the server doesn't respond within the timeout, the server is unreachable, or the server returns an error. The setting offers two outcomes. Either the request is blocked, or it proceeds without inspection. So a late reply leads to a block only if your organization chose to block; with the other choice, the request continues uninspected.